Luis runs infrastructure for an online retailer whose Google Cloud projects sit inside a VPC Service Controls perimeter. He had verified the workload identity provider and the service account grant, yet Claude still reported `injection failed` with HTTP 502 whenever a colleague asked it for Google Cloud data.

A perimeter is one of the things that can refuse a request made through Claude Tag's federated agent access, the feature that lets Claude exchange its identity token with Google Cloud. Claude's message doesn't say which check failed, so Luis needs the right log. A perimeter refusal is written to the Policy Denied audit log, in the project that holds the workload identity pool or the service account. If he finds the refusal there, the fix is to add an ingress rule.